MCP server setup in Claude Managed Agents is divided between two objects. MCP stands for Model Context Protocol. The agent definition lists each server in `mcp_servers` with its `type`, `name` and `url`, and that array offers no field for authentication. The OAuth credentials go into a vault, the store where Anthropic manages credentials on your behalf, and the vault is attached through `vault_ids` at session creation. Because of this division, an agent definition can be reused without carrying secrets.

```json
{
  "mcp_servers": [
    { "type": "url", "name": "linear", "url": "https://mcp.linear.app/mcp" }
  ]
}
```